A platform team keeps its shared agent tooling in a separate checkout next to each product repository. Ines, who maintains an agent for one of those products, has been pasting the shared folders into her repository and re-pasting them whenever they change.

The Claude Agent SDK can read them where they are. Ines passes the shared checkout through the `additionalDirectories` or `add_dirs` option, which the SDK hands to Claude Code as `--add-dir`. For each directory passed that way, the `"project"` setting source also loads its `.claude/skills/`, `.claude/commands/`, and `.claude/agents/` folders.

This loading belongs to the `"project"` source, so the setting sources option (`settingSources` in TypeScript, `setting_sources` in Python) must include `"project"`. Omitting the option also works, because that is equivalent to `["user", "project", "local"]`.